**Weird one: `nullable` on a string field is fine, but `nullable` on a nested object gets me a 400. Claude model newer than 5.5, OpenAI SDK, `response_format`. What's the rule?**

Through the OpenAI SDK compatibility layer, a `response_format` schema can't contain keywords from outside JSON Schema, except on Claude 5.5 and earlier models. A custom keyword such as `x-order` produces a 400 error.

`nullable` is the one exception to that rule, and only in certain positions. The layer accepts it on strings, numbers, booleans, arrays, and enums. It returns a 400 error when `nullable` appears:

- on an object
- next to `anyOf`, `allOf`, or `$ref`
- inside `allOf`

Your nested object falls under the first case, so remove `nullable` from it.